A museum's web technician runs a nightly shell job that asks Claude to write exhibit descriptions and waits for each full reply. She wants curl to have a time limit and has been guessing at a number.

Anthropic's curl examples for the beta Create a Message endpoint of the Messages API give her a starting value. The non-streaming examples, those with `"stream": false`, set the curl timeout option `--max-time 600` on Claude Platform on AWS, on both Google Cloud options (Anthropic managed and Google managed) and on Microsoft Foundry. Her museum uses Microsoft Foundry:

```bash
curl https://$ANTHROPIC_FOUNDRY_RESOURCE.services.ai.azure.com/anthropic/v1/messages \
    -H 'Content-Type: application/json' \
    -H 'anthropic-version: 2026-10-21' \
    -H "api-key: $ANTHROPIC_FOUNDRY_API_KEY" \
    --max-time 600 \
    -d '{"max_tokens": 1024, "model": "claude-opus-5-5", "stream": false,
         "messages": [{"role": "user", "content": "Hello, world"}]}'
```

`--max-time` is a curl command-line option, so it sits beside the headers and outside the JSON body.